On Wednesday afternoon, a gym owner named Felix checks his dashboard and panics: this week's new memberships are far below last week's. He is about to cut his advertising.

Felix is comparing three days with seven. The `/validate-data` skill in the data plugin of Anthropic's knowledge-work-plugins repository calls this incomplete period comparison, meaning a partial period set against a full one. Its examples are "This week's signups are down," checked on a Wednesday against a full prior week, and "January revenue is $500K vs. December's $800K" when January isn't over yet.

The skill offers two ways to prevent it: filter to complete periods, or compare the same day of month or the same number of days. Felix can either wait until the week ends or compare this Monday through Wednesday with last Monday through Wednesday.